After a policy push to Ubuntu devices, users at a logistics firm report that Claude tries to load claude.ai and no longer uses the company's inference provider. The administrator had created a small system-wide file containing nothing except the settings meant to stop calls to Anthropic, leaving the provider settings in each user's local configuration.

That file is the cause. In Claude Desktop on third-party (3P) on Linux, the keys that turn off connections to Anthropic must not be placed in `/etc/claude-desktop/managed-settings.json` on their own. When they are, the app ignores the user's local configuration, including its inference provider, and tries to load claude.ai.

An administrator deploying the offline `.deb` package should keep those keys together with the rest of the configuration delivered to the devices, and deliver it before installing the package.